**Citing the right anthropic.com page for safety results**

A student writing about how Claude Opus 5.6 was evaluated for safety, and what was decided about deploying it, first lands on the launch post at https://www.anthropic.com/claude-opus-5-6-and-sonnet-5-6. That post is the model's announcement, a different publication from the one needed. The safety evaluations and deployment decisions are recorded on the same site at https://www.anthropic.com/document/claude-opus-5-6-sonnet-5-6-system-card, which is the Claude Opus 5.6 system card.